Before reorganizing his repositories, Tomás, a data engineer, copied a Claude Code transcript file (the `.jsonl` file where a conversation is saved) by hand into a second project's storage as a backup. Now, from an unrelated folder, `claude --resume <session-id>` tells him that the session can't be found.

The duplicate is the cause. After checking the current project directory and its git worktrees, Claude Code searches the other projects on the machine, and it resolves the ID only when exactly one other project holds a transcript with messages for it. With two copies, it reports not-found instead of resuming an arbitrary one. When no stored session matches an ID, the message is `No conversation found with session ID: <session-id>`.

Tomás can say which file he means, because `claude --resume <transcript-path>` resumes the session stored in the `.jsonl` file at that absolute path.